**Four look-alike pairs in a Claude Managed Agents session**

A session in Claude Managed Agents is an agent instance running inside an environment. Several of its fields and operations come in pairs that are easy to confuse.

**`usage.list_cost` and `budget`.** The first reports what the session has consumed so far, priced at public list rates. It has the shape `{amount, currency}`, and `amount` is an integer string in minor units, meaning cents. The second is the spend cap, an object on sessions that were given a cap at creation. Its amount is in cents too, so "500" is $5. An update may change or remove the `budget` and can do nothing else with it.

**`usage.active_seconds` and `stats.active_seconds`.** Suppose three threads run over the same 20 seconds. The `usage` figure is 20, because it measures time with at least one thread running and counts overlap once. The `stats` figure is 60, because it sums each thread's time.

**Archive and delete.** Neither can be undone. An archived session still exists but is read-only. A deleted session is permanently gone, along with its event history, container and checkpoints.

**The shell stream and the Console trace.** Both show a session as it works. In a terminal, the `ant` CLI follows events:

```sh
ant beta:sessions:events stream --session-id "$SID" --format yaml
```

In a browser, the Anthropic Console has a trace view for every session at `https://platform.claude.com/workspaces/{workspace}/agents/sessions/{session_id}`, where tool calls and messages arrive in real time. The `{workspace}` segment is the workspace that the API key belongs to.